Gabriel let a blocked plugin update through for his operations team on Monday. On a second reading of the files he no longer trusts it and wants to take his decision back, hoping the team will return to the version they had before.

In a Claude Enterprise organization, an allow past skill and plugin security scanning can be undone. Gabriel opens the same page where he allowed it, by selecting the plugin's row on the **Inventory** tab of **Plugins & skills**, or the **Plugins** page, in **Organization settings**. He selects **Revoke**, then **Remove allow**. The scan's result applies again, so the version it blocked is blocked again. His hope about the older copy won't be met, because revoking doesn't bring back an earlier version.